`chat-sdk/` is a Claude Managed Agents quickstart that puts a research analyst in a browser chat using Vercel's Chat SDK. Every conversation is one persistent session, and the conversation ID is the session ID. The analyst researches with web search, and its final brief streams token by token through session `event_deltas` previews while a live feed displays the tool calls. No third-party credentials are needed. Swapping the adapter moves the same handler to Slack, Teams, Discord, Telegram, or WhatsApp.